**Incident review: the morning the PDF summarizer stopped**

*Background.* An internal tool, written with Anthropic's Python SDK, summarized publicly hosted reports through Claude's Messages API. Each report went in as a content block of `"type": "document"`, the block that carries a PDF. Since the reports lived online, the team used a URL source, with the question in a text block after it:

```python
client = anthropic.Anthropic()
message = client.messages.create(
    model="claude-opus-5-6",
    max_tokens=1024,
    messages=[{
        "role": "user",
        "content": [
            {"type": "document", "source": {"type": "url", "url": report_url}},
            {"type": "text", "text": "Summarize this report in five sentences."},
        ],
    }],
)
```

On success, the tool read the text blocks in the response's `content` and logged `input_tokens` and `output_tokens` from `usage`.

*Symptom.* Every call failed with the error code `organization_media_urls_disabled`, although no code had changed.

*Cause.* An admin of the organization had turned off PDFs by URL in the Claude Console. With that setting off, a request that points to a PDF by URL fails with this code.

*Options.* A `document` block accepts three kinds of `source`: a URL, base64-encoded data, or a `file_id` from the Files API, where files are uploaded ahead of the request. The platform determines which kinds can be used. Either of the two remaining kinds resolves this error.

*Fix.* The tool now downloads each report and sends its bytes inside the request as base64, the source normally chosen for local files or PDFs without a URL:

```python
import base64

with open("report.pdf", "rb") as f:
    pdf_data = base64.standard_b64encode(f.read()).decode("utf-8")

document_block = {
    "type": "document",
    "source": {"type": "base64", "media_type": "application/pdf", "data": pdf_data},
}
```

`document_block` replaced the URL block, and the text block stayed as it was.